Line spacing of 1.15x on body paragraphs and uncompressed body text at the full 9pt (size: 18) are the settings that the S&P Global plugin's tear-sheet skill specifies for its sales briefing. They treat whitespace as a feature and aim for the feel of a briefing memo rather than a data terminal, without loosening the rigor of the content. The template that uses them, intended as the warmest and most readable tear sheet, is Sales / Business Development.